**Q: Doesn't the Zoom plugin's sentiment example raise an alert every time someone says something negative?**

Not every time. In the AI Integration guide of the Zoom plugin (partner-built folder of Anthropic's knowledge-work-plugins repository), the alert needs two conditions: the sentiment is negative and the confidence is above 0.8.

The example sends each transcript segment to OpenAI's `gpt-4` with `response_format: { type: 'json_object' }`. Its prompt asks for JSON holding a sentiment (positive, negative or neutral), a confidence from 0 to 1, and emotions. A `SentimentTracker` class stores every result in a timestamped history and emits a `negative_sentiment` alert only when this check passes:

```javascript
if (sentiment.sentiment === 'negative' && sentiment.confidence > 0.8) {
  this.emit('alert', { type: 'negative_sentiment', data: sentiment });
}
```